Who is allowed to manage users in a Claude Console organization? Only the `admin` role, which also carries the permissions of the other four organization-level roles. Managing API keys comes with `developer`, managing billing details comes with `billing`, and using Claude Code comes with `claude_code_user`, each together with playground access. A member who can use the playground and nothing more holds the `user` role. Claude Enterprise organizations don't share this list, because their roles differ and include owners and a primary owner.